Decision rights in the Model Context Protocol (MCP) Interceptors Working Group (WG) depend on the type of decision. Technical design within scope is settled by WG consensus. Additive spec changes need WG consensus followed by Core Maintainer approval. Breaking or fundamental spec changes need WG consensus, Core Maintainer approval, and wider review. Expanding the group's scope requires Core Maintainer approval.